If the spend reading for a Claude Enterprise member is temporarily unavailable, the Spend Limits API does not signal it with an error. It reports `"0"` instead. A job that flags members nearing their cap could therefore see zero spend for a heavy user during such a gap. The field that behaves this way is `period_to_date_spend`, and it should be handled as an informational figure.